Risk detection email alerts in self-hosted Claude Managed Agents rely on the server having email configured. Risk detection is the feature that reviews the sessions of selected agents, and it is turned on in the console on your server. To receive its alerts by email, set up email on that server first.